Users of a team chat bot can connect a calendar MCP server in the middle of a thread, and the bot offers hundreds of other integrations that most threads never touch. The developer needs new abilities to show up without wiping the reasoning that Claude Fable 5.2 has accumulated.

Claude Fable 5.2 has preserved thinking: the Claude API checks earlier `thinking` blocks against the system prompt, tools and messages before them. For a large catalogue, or a tool that arrives late (an MCP server, a plugin, a permission granted mid-session), leave the tool out of `tools` until it is available.

On that turn, append it to `tools` with `defer_loading: true`. Then announce it with a `tool_addition` block in an appended `role: "system"` message, placed after a user message. The block requires the beta `mid-conversation-tool-changes-2026-07-01`.